A logistics analyst named Tomás has Anthropic's mcp-server-dev plugin installed and wants Claude to reach his company's shipment-tracking API. He wonders whether he must remember a special command to get the plugin's guidance.

Ordinary wording is meant to be enough. The plugin, from the claude-plugins-official GitHub repository, has an entry skill called `build-mcp-server`, and its description lists the requests it should be used for: "build an MCP server", "create an MCP", "make an MCP integration", "wrap an API for Claude", "expose tools to Claude" and "make an MCP app". It is also meant to apply when someone discusses building something with the Model Context Protocol (MCP). Tomás can ask to "wrap an API for Claude" and describe the tracking service. The skill's job from there is to question him about the use case and recommend a deployment model.